**We pretty-print incoming JSON for our logs by parsing it and writing it back out. It's the same data, so surely I can feed that tidy copy into Managed Agents webhook verification in Java?**

Keep the tidy copy for the logs only. The value you give to `UnwrapWebhookParams.builder().body(rawBody)` has to be the request body as it was received, and a version that was parsed and serialized again does not qualify. Hold on to the original body in your handler and pass that one:

```java
var webhookEvent = client.beta().webhooks().unwrap(UnwrapWebhookParams.builder()
    .body(rawBody) // the request body as received, not re-serialized
    .headers(Headers.builder().putAll(requestHeaders).build())
    .build());
```

`unwrap` checks the signature and timestamp and parses the event, or throws `AnthropicWebhookException`.